`chat_cowork_unified_daily_active_user_count`, `chat_cowork_unified_weekly_active_user_count` and `chat_cowork_unified_monthly_active_user_count` are optional fields in the Claude API's Get Activity Summaries response (`GET /v1/organizations/analytics/summaries`, Claude Enterprise plan, `read:analytics` scope). They count users with activity in Chat and Cowork unified on the requested day, in the 7-day rolling window and in a 28-day rolling window. The monthly window becomes 30 days when the request filters by `rbac_group_id`. All three are omitted where Chat and Cowork unified is not available.